Nadia evaluates coding tools for her university lab. In late May 2026 she compared Claude Code runs on Opus 4.7 and Opus 4.8 and wanted her write-up to say whether both models started from the same built-in instructions.

By default they did not. Those built-in instructions are the system prompt, and Claude Code 2.1.154, released May 28, 2026, made the lean system prompt the default for all models apart from three exceptions: Haiku, Sonnet, and Opus 4.7 and earlier.

Under that release, Nadia's Opus 4.8 sessions used the lean system prompt by default, while her Opus 4.7 sessions fell among the exceptions. A colleague's runs on Sonnet or Haiku were excepted too. Her write-up should therefore record the model along with the Claude Code version, which `claude --version` prints.